When code is submitted to the Anthropic SDK for Rust (GitHub repository anthropics/anthropic-sdk-rust) on an employer's behalf, the employer may hold rights in that work. If so, the contributing guide says that the employer should put its signature on an agreement too. Writing to opensource-cla@anthropic.com is the way to set this up, and the agreement in question is Anthropic's Corporate CLA, where CLA stands for Contributor License Agreement.